The typing indicator in a marathon-training chat app switches off as soon as the first Claude API response arrives. When a runner asks about the weather, the indicator vanishes while the answer is still missing, because that first response was only a tool call.

The app is confusing a request with an assistant turn. A tool loop counts as one assistant turn, however many requests it takes:

```text
User:      What's the weather in Paris?
Assistant: [thinking] [tool_use: get_weather]
User:      [tool_result: 20°C, sunny]
Assistant: [thinking] [text: It's 20°C and sunny in Paris.]
```

These four lines are a single turn in two requests. The third line has the user role, yet a user message that holds tool results continues the turn. Only Claude's full response ends it, so that is the moment to hide the indicator. Either `thinking` block can be missing, which makes them unsuitable as turn markers.